Error handling around a Claude Managed Agents session create can include a fallback for the case where non-blocking tool calls are unavailable. Take this Python SDK request:

```python
session = client.beta.sessions.create(
    agent=AGENT_ID,
    environment_id=ENVIRONMENT_ID,
    async_tools={"type": "enabled"},
)
```

It can come back as a 400 because a model doesn't support the feature, or because the feature isn't offered to the caller or for this configuration. The fallback is to repeat the call minus the `async_tools` line and tell the user. Trigger it when `error.details.error_code` equals `"async_tools_unsupported"`.